**Two roles to keep apart in Managed Agents on Amazon Bedrock**

A session in Claude Managed Agents on Amazon Bedrock (beta) has a sandbox, and that sandbox has an execution role. Separately, the agent stores an IAM role that its sessions can take if the create-session request doesn't name one. Reading the role on the agent object tells you about the second of these, not about the sandbox's execution role. The agent field that holds that stored IAM role is `execution_identity`.